Interactive user interfaces delivered over the Model Context Protocol (MCP) need to behave safely and in the same way on hosts built independently of each other. Reaching that goal takes a shared specification, an SDK, reference implementations, a security model, conformance work, and written guidance. All of these belong to one official MCP extension for interactive UIs, and the body that defines that extension, evolves it, and keeps it maintained is the MCP Apps Working Group.